While reviewing a colleague's pull request for a Zoom overlay app, Hana sees one name spelled two ways. The setup list, copied from the official guide, has a lowercase "v", and the method call elsewhere has a capital "V". She wonders which one is right.

The capital "V" is right. The Layers API reference in the partner-built Zoom plugin (anthropics/knowledge-work-plugins) flags this as a gotcha for the Zoom Apps SDK: the official guide lists `clearWebview` in one config example. Developers should write `clearWebView`, in camelCase, because that spelling matches the actual method name.

Hana asks her colleague to correct the entry in the `capabilities` array that the app passes to `zoomSdk.config`. In the reference's list of required capabilities, the webview pair appears on one line:

```javascript
    'drawWebView', 'clearWebView',
```